The completion-time advisor call in Anthropic's Haiku coding prompt has a precondition: the deliverable must already be durable. When a Claude Haiku 4.5 executor believes its task is complete, it first writes the file, saves the result, or commits the change, and then calls the stronger advisor model for review through the Claude API's beta advisor tool. The prompt states the reason: "The advisor call takes time; if the session ends during it, a durable result persists and an unwritten one doesn't."